The draft rebalance plan in the portfolio-rebalance-review skill (Claude for Financial Advisors) is a table with six columns:

```
| Account | Trade | Security | Shares/$ | What it addresses | Est. Tax Impact |
|---|---|---|---|---|---|
```

`Trade` reads Buy or Sell. `What it addresses` states what the trade changes, for example "brings Fixed Income back inside its band", and never why the trade should be made. The plan also includes totals for estimated realized gains/losses, transaction costs and before/after drift.